**`view` and `view_range` in the memory tool**

`view` is the Claude API memory tool command that shows the contents of a directory or a file under `/memories`. For text files it accepts an optional `view_range`. The form `[start_line, end_line]` returns those lines, while `[start_line, -1]` returns everything from `start_line` to the end of the file. Your client-side handler answers the request below with lines 1 through 10 of `notes.txt`:

```json
{
  "command": "view",
  "path": "/memories/notes.txt",
  "view_range": [1, 10]
}
```